**A style guide that lives outside the project**

Tomás, a technical writer, uses a plugin whose skill tells Claude to consult reference files in the plugin's install folder. His administrator limits Claude Desktop Code sessions to certain folders, so he expects to have to paste the style guide into each project.

That may be unnecessary. The administrator's key, `allowedWorkspaceFolders`, lists the folders that Claude works in, and Claude's file tools normally stay inside them. Plugin files are an exception: Claude's Read, Grep, and Glob tools can read a plugin's install folder outside those folders for certain plugins. Which plugins qualify depends on whether the session is local or over SSH, on the `disableSideloadFlags` setting, and for some plugins on the Claude Desktop version.

The access is for reading only. If Tomás asks Claude to change the style guide there, its Write and Edit tools are still refused in those folders.